I'm new to drug discovery data, and a colleague mentioned the ChEMBL Connector for Claude. I had assumed the ChEMBL Database was just a catalogue of compound names collected automatically, with no measurements attached. Have I got that right?

No, on both counts. The ChEMBL Connector's listing in the Claude marketplace describes the ChEMBL Database as "a manually curated resource of bioactive drug-like compounds with quantitative binding and functional data against biological targets." Curation is manual, according to that description, and the compounds come with numbers: quantitative data of two kinds, binding and functional, each measured against biological targets. The compounds it covers are those that are bioactive and drug-like. The ChEMBL Connector is what gives Claude access to this database.